An IT helpdesk bot has to open and close tickets in an internal tracker. Its developer already wrote a configuration for the Claude API that points to the tracker's tool server by web address. Now that the bot is moving to Claude Managed Agents on Amazon Bedrock (beta), he wonders where the address and the tracker's access token should go.

On Amazon Bedrock, MCP servers, which supply an agent with external tools, are Amazon Bedrock AgentCore Gateways. An agent names a gateway by its Amazon Resource Name (ARN) instead of by URL, so the gateway's ARN takes the place of the address. The gateway holds its tools' credentials, which makes it the home for the tracker's token. It also sets the tool names, so any helpdesk code that refers to a tool by name should use the gateway's names.